**Subagents that stopped starting their own subagents**

An application whose subagents used to launch further subagents will see that behavior stop by default after upgrading the Claude Agent SDK for TypeScript to 0.3.217. That release cut the nesting depth cap, which had been 5, down to 1. Deeper nesting remained available as an opt-in: the way to permit it is to set `CLAUDE_CODE_MAX_SUBAGENT_SPAWN_DEPTH`.